A new tunnel token takes six steps when an MCP tunnel on Claude Platform (research preview) runs under Docker Compose with programmatic access:

1. Raise the version integer in the `setup` service command.
2. Set the Workload Identity Federation identifiers.
3. Mint a fresh OIDC JWT.
4. Run `docker compose run --rm setup`.
5. Run `export TUNNEL_TOKEN=$(sudo cat data/tunnel-token)`.
6. Run `docker compose up -d cloudflared`.

The argument that carries the integer in step 1 is `--token-version`.